**Subagent threads: the next message after a stop**

A subagent's thread in a Claude Managed Agents (beta) session with async tools follows a broad rule: after any stop except the budget, the next message to it ends scripts. The usual conditions for a message that ends scripts hold there, as they do on the primary thread. The message has to come before the thread goes idle. A script that waits only on you stays open. And the rule doesn't cover an error that comes as a thread starts to run again.